An operations engineer scrolls through a long config file for an internal proxy and wonders which features a security review should cover. His instinct is to pick the settings that sound protective and skip the rest.

The configuration interaction audit in the Claude Security plugin for Claude Code decides scope differently. Claude first builds an inventory of enforcement points, which are the places in the code where a security check actually executes, together with the handlers or resources each check guards. That inventory is the audit's definition of a "security-relevant feature." In the audit's words, "a feature is in scope because its enforcement point is, not because an option's name sounds like security." So the engineer's feature is covered when its check appears in the inventory, and a security-sounding option name does not bring a feature into scope.